**Q: We let users fix typos in old messages before continuing a chat. Harmless on Claude Fable 5.1, right?**

Not if a thinking block follows the edited message. On Claude Fable 5.1, launched September 1, 2026, the API checks that nothing before a replayed thinking block has changed. That covers `system`, `tools`, and earlier messages, so a corrected typo is a change. Replaying the block after it returns a 400 error for accounts that are new on or after August 31, 2026.

On Amazon Bedrock and Claude Models on Google Cloud (Google managed), whether an account counts as new goes by its first use of any Claude model there. With the `thinking-binding-controls-2026-08-01` beta header, you can set `prefix_mismatch_behavior` to reject or drop blocks that fail the check.